A browser hands the result of a Claude Code sign-in back through a port that Claude Code opens on `127.0.0.1`. This applies whether you started with `/login`, `claude auth login`, or `claude setup-token`. If opening that port fails, you see one of two messages with the same underlying cause. When the sign-in carries on anyway, the text starts with `The browser can't return the sign-in to Claude Code automatically`. When it halts, the text includes `Couldn't start the local listener that receives the browser sign-in`.